# Flashcards: the numbers of Claude project tags

Each card below concerns project tags (tag key and value pairs on claude.ai projects) as managed through the Admin API, a beta feature under the header `ce-project-tags-2026-10-09`.

**Front:** How many active tag keys can one organization have?
**Back:** It can have 64.

**Front:** Which other limit is also 64?
**Back:** The number of tag keys in a single request to set tags. Keys being removed count toward the 64.

**Front:** How many tags may a project have once a request completes?
**Back:** At most 16.

**Front:** Do tags under an archived tag key count toward that 16?
**Back:** Yes, they are included.

**Front:** How large can a tag key's list of values grow?
**Back:** It can hold 250,000 active values.

**Front:** What lengths are valid for a value?
**Back:** A value has 1–256 characters, so an empty value is too short.

**Front:** Is `ANTHROPIC:demo` an acceptable value?
**Back:** No. A value can't start with `anthropic:`, and case is ignored for this check.

**Front:** Is a 20-character value always acceptable?
**Back:** No. Leading or trailing whitespace rules it out, as do tabs, line breaks, other control characters and invisible characters such as zero-width spaces or the joiners inside combined emoji. Spaces and commas within the value are allowed.

**Front:** How long does a tag change take to reach reports?
**Back:** It can take some hours. Until then, later usage can appear under the previous value or under no value.

**Front:** When do reports fix that misplaced usage?
**Back:** They usually correct it within 1 or 2 days.